The Code tab, which leads to Claude Code sessions in the Claude app for iOS and Android, may not appear for everyone. If it is missing, your plan or your organization may not include these features. A different case is seeing **Not available in this app** or **Not available in a mobile browser**. For either message, ask an Owner whether your organization restricts access to the Claude mobile apps.